**Q: We interviewed a dozen people. My understanding is that the employment-legal memo doesn't need a credibility write-up for every one of them. Correct?**

That's correct. In the memo template of the internal-investigation skill, from the employment-legal plugin in Anthropic's claude-for-legal repository, the Credibility Assessment addresses only witnesses whose credibility is determinative. The template defines that term: the finding on an issue depends on which account is credited. A witness whose account would not change any finding is left out of it. The Credibility Assessment is also standalone, with its own heading after Factual Findings and before Relevant Policies.